Catching API and stream failures is the host's job when running the merchant agent from Anthropic's `commerce-agents` repository on the Messages API. Such a failure propagates out of `MerchantAgent.stream_turn`, so the host application must catch it and send its own `error` event, and `examples/demo_common/host.py` is the example to read. Three other endings are covered by the `merchant_agent_runtime` package: when a turn is declined by the model, exceeds the context window, or has shown nothing, it closes with an `error` event that holds a plain notice.